A cell biologist points out that the binder was designed against one isolated domain, while the real protein sits on a membrane, carries sugars and has neighbouring domains. Section 5, Native context, of the binder-gauntlet dossier template takes up that concern. Binder-gauntlet, a skill in Anthropic's life-sciences GitHub repository, starts from one target domain with a public structure. In this section the dossier lists target glycosylation sequons and annotated sites, disulfides, and natural variants that lie within or adjacent to each binder's footprint on the target. It reports the result of re-predicting the leads against the full extracellular region or full domain architecture. It also describes the binder's approach direction relative to the membrane or neighbouring domains.